A failed start is the exit of a Claude Code self-hosted runner that can't start with the configuration or host it was given. The runner exits seconds after it starts, and it exits the same way each time it is restarted. Restarting it faster doesn't help. A person needs to read the runner's output and fix the cause. Runners are the processes that execute Claude Code cloud sessions inside your network in self-hosted environments, a public beta on Team and Enterprise plans.